**Avoiding ambiguous type names in a beta-only C# file**

The simplest way to keep CS0104 out of code that calls `client.Beta.Messages.*` is to leave the non-beta namespace unimported. That compiler error appears when the Anthropic C# SDK's two Messages namespaces are imported side by side, because an unprefixed name such as `MessageCreateParams` can then refer to either one. For beta Claude API work, dropping `using Anthropic.Models.Messages;` leaves one safe directive:

```csharp
using Anthropic.Models.Beta.Messages;
```